Augment Code's chat, part of a development tool that uses Claude on Google Cloud, is described in Anthropic's case study as valuable during critical incidents. Co-founder Scott Dietzen said, "During a 2:00 AM outage, you can ask our chat about the issue and immediately get oriented toward the solution. You can trust the answer because the AI understands how all the components interconnect."